Getting `claude-opus-5-6` to pause over a lookup result before its next move can be encouraged with a plain instruction. Anthropic's inventory agent on the Claude API enables adaptive thinking and, with each request it sends, includes this sentence: "After each tool result, reflect on what it shows and plan your next step before you act." The sentence is kept apart from the `messages` history. It is passed as the system prompt, through the `system` parameter of `client.messages.create` in the Python SDK.